**Q: I'm new to this. My best product is flying off the shelves, but I'm nearly out of it. Should I expect Claude to suggest promoting it even harder?**

Expect a warning first. The content-strategy skill in Anthropic's Small Business plugin cautions that pushing a fast-selling product hard while inventory is low could create stockouts, meaning the item runs out, and frustrate customers.

The skill tells Claude to flag the low stock and suggest confirming inventory before any push. In its example, widget sales are strong but inventory is down to 5 units, and the flag reads: "Before pushing, confirm inventory. Consider promoting a similar alternative or pausing until restock." Those are the two options Claude is told to raise while the product is scarce.